**I've used agents for bug fixing before. What does a realistic Ralph Loop invocation look like with both a finish condition and a cap?**

The help command of the Ralph Loop plugin for Claude Code gives an interactive bug-fix example:

```
/ralph-loop "Fix the token refresh logic in auth.ts. Output <promise>FIXED</promise> when all tests pass." --completion-promise "FIXED" --max-iterations 10
```

The prompt itself tells Claude when to output the `<promise>` tag, the marker that signals completion, and `--completion-promise "FIXED"` names the matching phrase. `--max-iterations 10` stops the loop automatically after ten iterations. In the example, the loop attempts fixes, runs the tests, sees the failures and iterates on the solution, all within the current session.